A K number, a DEN number and a product code identify three of the FDA documents cited in a device trial's protocol: the predicate device's 510(k) Summary, the De Novo Classification Order, and the device's classification. A fourth item, FDA Class II Special Controls Guidance, is cited by device type. These are the templates for the device-specific reference category, used only if the intervention is a device, in Step 4 of the clinical trial protocol skill from Anthropic's life-sciences GitHub repository.